**Q: If my MCP server marks its tool list as public for caching, who can end up reusing it? Every call requires a token, so I figured it stays with that caller.**

It can reach any user. In the Model Context Protocol (MCP) specification, version 2026-07-28, `cacheScope: "public"` declares that the response contains no user-specific data. Any client, shared gateway or caching proxy MAY then store it and serve it to any user. This applies even to results from an authenticated endpoint, where different access tokens can use the same cache.

`"public"` suits lists of tools, prompts and resource templates when they are identical for all users. If your tool list is filtered and varies per user, set `cacheScope` to `"private"` instead.